**Q: Claude is smart, so I usually just hint at what I'm after and let it work out the rest. Any reason to stop doing that?**

Yes. The key takeaway on clear and direct prompting in Anthropic's "Building with the Claude API" course is that Claude responds best when you treat it like a capable assistant who needs clear direction, rather than someone who has to guess what you want. Hinting pushes Claude into guessing. The course's advice is to start the prompt with a direct action verb, such as "Write," "Create," or "Generate," and to be specific about the task. For example, instead of remarking that geothermal energy sounds neat, write "Identify three countries that use geothermal energy. Include generation stats for each."